Overweighting a mismatch between an email's sender and the name in its signature caused a classifier to mark routine Google Workspace notifications as malicious across customer mailboxes. A patch was ready within hours of the first miss, with no action required from the customer. It came from a proposed rubric change that was checked for generalization and then scored against the evals. Anthropic's case study gives this as an example of Doppel's self-healing loop correcting the company's phishing detection.